**Passing tool input as one dictionary**

One Python dictionary carries the whole input when Claude's script invokes a tool. To look up whether an employee had a custom travel budget exception, `claude-sonnet-4-6` placed the key `user_id` and the employee ID in a dictionary and handed it to a function named after the tool:

```python
get_custom_budget({'user_id': emp_id})
```

This call comes from the Claude Cookbook's November 24, 2025 expense example. The Claude API feature that exposes tools as functions inside the code execution environment is Programmatic Tool Calling.